An operations lead wants to see quotas and analyze usage, an analyst wants Claude to produce Excel workbooks and PowerPoint decks, and an on-call engineer wants to raise issues with Anthropic directly. For a company on Amazon Bedrock, one migration addresses all three. The Claude Console supplies the quota and usage views, Agent Skills generate the documents (Word and PDF as well), and Anthropic provides direct support. All of these come with Claude Platform on AWS.